Get Compliance Settings (`GET /v1/organizations/compliance_settings` in the Claude API) answers a successful call with status 200 and a small JSON body. For an organization where the Compliance API is enabled, the body contains a `state` object whose `type` is `enabled`, alongside the top-level `type` of `compliance_settings`:

```json
{
  "state": {
    "type": "enabled"
  },
  "type": "compliance_settings"
}
```